**Q: Is there an API call that shows every role set up in our org? We're on Claude Enterprise.**

Yes. The Claude API has a List RBAC Roles endpoint, `GET /v1/organizations/rbac_roles`, which lists the RBAC Roles in your organization. RBAC is short for role-based access control. The full URL is `https://api.anthropic.com/v1/organizations/rbac_roles`.

Your plan matters here: the RBAC Roles API is available to Claude Enterprise organizations only, so you qualify. An organization of any other type can't use this endpoint. The roles come back in a `data` array, and each one is marked as either built-in or custom in its `source` field.